Mei wrote a quick script to count what her university department has made in Claude, and every call hands back no more than 20 items. With thousands to get through, she tried asking for 1,000 at a time.

The batch size for `GET /v1/compliance/apps/code/artifacts`, the List Code Artifacts endpoint of the Claude Compliance API, comes from the optional `limit` query parameter. It sets the maximum number of results, defaults to 20, and accepts values from 1 to 100, so 1,000 is outside the allowed range. The largest request looks like this:

```bash
curl "https://api.anthropic.com/v1/compliance/apps/code/artifacts?limit=100" \
    -H 'anthropic-version: 2026-10-21' \
    -H "Authorization: Bearer $ANTHROPIC_COMPLIANCE_API_KEY"
```

Because `limit` is a maximum, a page can hold fewer Artifacts or none at all. Mei still passes each `next_page` token as `page` until `next_page` is absent.